Fatima, a QA lead, inherited a plugin catalog from a colleague who left. She worries that some keys in the file are misspelled or were made up, and she was about to compare each one against a reference list by eye.

The file is `marketplace.json`, which defines a Claude Code plugin marketplace, and the built-in validator does that comparison for her:

```bash
claude plugin validate ./my-marketplace
```

The command flags fields it doesn't recognize in two places: at the top level of `marketplace.json`, where `name`, `owner` and `plugins` live, and inside a plugin entry, meaning one object in the `plugins` array. Unknown fields are reported as warnings. If her colleague typed `descripton` for `description` in an entry, that key counts as unknown, so Fatima should read the warnings in the output to find slips of that kind.